Anthropic PHP SDK 0.43.0 or later is what lets `$client->files` reach the Claude Files API with no beta header. The Files API is out of beta, and `files-api-2025-04-14` is the header of older code, which should be moved off it. On a supported version, an upload is simply:

```php
use Anthropic\Core\FileParam;

$file = $client->files->upload(
    file: FileParam::fromResource(fopen('upload_me.txt', 'r'), contentType: 'text/plain'),
);
```

One difference matters when migrating: requests that send the old header get `expiresAt`, the file's expiry time, only when an expiry was set.